A veterinary clinic's scheduling assistant books visits through an MCP tool while streaming its replies. One stream ended in a refusal with half-written tool input, and no backup model took over, although backups were configured.

This is how server-side fallback on Claude Platform (beta, header `server-side-fallback-2026-07-01`) treats tools. A fallback model can call them just as the requested model can. On a stream, however, a refusal isn't retried while a tool-use block is still open, whether the tool is a client tool, a server tool or an MCP tool. The API returns the refusal, and the open block's input can be cut off.

The assistant should check for a refusal before trusting that input. The refusal can still carry a token for a retry that the developer sends. A non-streaming request without a schema behaves differently: it is retried at this point.